MP4 is the export format, and an automated review is applied to every video: those are two claims made on claude.com for a plugin that has Claude produce branded, narrated videos. The marketplace listing says that it "reviews every video against automated quality gates and exports MP4s". The plugin described there is Video Creation Skills.